**Remote Control and voice dictation with gateway credentials**

Remote Control and voice dictation in Claude Code both rely on a claude.ai identity. Remote Control uses it to pair a live session with your account, and voice dictation uses it to reach the claude.ai transcription endpoint. Both are unavailable while `ANTHROPIC_API_KEY`, `ANTHROPIC_AUTH_TOKEN`, or an `apiKeyHelper` is active, as with a credential for an LLM gateway (an organization's proxy to the model provider). Remote Control is also disabled while `ANTHROPIC_BASE_URL` points at a non-Anthropic host, so signing in with claude.ai isn't enough on its own.